**Two repositories compared: the private and public sides of claude-code-playground**

The Anthropic DevRel team's claude-code-playground exists in two places. One is a private source repository, and the other is the public GitHub repository anthropics/claude-code-playground. CONTRIBUTING.md assigns them different roles.

| | Private source repository | Public repository |
| --- | --- | --- |
| New entries | Added here, by Anthropic staff only | Not added here directly |
| How content arrives | Staff pull requests | Manual publishing by a maintainer |
| Automation | CI runs the pre-flight scan and a secret scan on every pull request | Staff are told not to add automation that pushes to it or opens pull requests against it |

On the private side, checking is automated. The pre-flight scan is a check that staff run locally before opening a pull request, and CI repeats that same scan and adds a secret scan for every pull request.

Publishing to the public side is done by a person. A maintainer exports from a clean checkout of the private `main`, reviews the full diff, then commits and pushes by hand. The internal instructions for this are kept in the private repository.

The restriction on automation names five things. Anthropic staff are not to add CI jobs, bots, webhooks, hooks or scheduled tasks that push to the public repository or open pull requests against it.